**Q: New to all this. The corporate-legal plugin says Box isn't connected. How do I hook it up, and what do I lose if I skip it?**

The steps depend on where you work. The example instructions in the cold-start-interview skill of Anthropic's corporate-legal plugin give one route per product. In Claude Cowork, go to Settings → Connectors → Add → Box → sign in. In Claude Code, add the Box MCP to your config or via `/mcp`. Skipping it doesn't stop the plugin from working; you paste documents in yourself instead of having them pulled. Connecting Box makes those document pulls automatic.